# Worked example: calling the Java weather server from a hand-written `McpClient`

Suppose you want a forecast for latitude 47.6062, longitude -122.3321 and the active alerts for New York, and you want to get them in Java code without opening Claude for Desktop. The Spring AI Java MCP weather server communicates over STDIO (standard input and output) and uses Model Context Protocol version 2025-11-25, so a client that supports only 2026-07-28 cannot connect to it. A synchronous `McpClient` can connect to it directly.

**Step one: describe the server and connect.** `ServerParameters` holds the launch command, `StdioClientTransport` wraps those parameters, and `McpClient.sync` builds the client on that transport.

```java
var stdioParams = ServerParameters.builder("java")
  .args("-Dspring.ai.mcp.server.stdio=true", "-jar", "/ABSOLUTE/PATH/TO/PARENT/FOLDER/mcp-weather-stdio-server-0.0.1-SNAPSHOT.jar")
  .build();

var stdioTransport = new StdioClientTransport(stdioParams, McpJsonDefaults.getMapper());

var mcpClient = McpClient.sync(stdioTransport).build();

mcpClient.initialize();
```

**Step two: ask what the server offers.** Once `initialize()` has run, one call retrieves the tools:

```java
ListToolsResult toolsList = mcpClient.listTools();
```

**Step three: call the tools.** A tool is a function that the server exposes. In this server, each tool takes the name of a Java method annotated with `@Tool`, and the keys of the argument map are that method's parameter names.

```java
CallToolResult weather = mcpClient.callTool(
  new CallToolRequest("getWeatherForecastByLocation",
      Map.of("latitude", 47.6062, "longitude", -122.3321)));

CallToolResult alert = mcpClient.callTool(
  new CallToolRequest("getAlerts", Map.of("state", "NY")));
```

Both calls return a `CallToolResult`. The `state` argument is a two-letter US state code such as CA or NY.

**Step four: finish.** The session ends with a graceful shutdown:

```java
mcpClient.closeGracefully();
```